How many pages can Claude fetch in one turn of a Messages API conversation? No default ceiling exists, so a developer who wants one has to state it on the web fetch tool, for example as `"max_uses": 10`. That number normally covers a single turn. It becomes a per-request number under the Resumable Messages beta whenever a resumption token is used to continue the turn, which lets the turn as a whole make more calls than configured. The `max_uses` parameter is absent from web fetch in Claude Managed Agents.